Lucia, a product manager, types her email address into the Claude Console login page in her desktop web browser, then opens the resulting email on her phone. She taps the button in the message and sees a code instead of her account, and she assumes something has broken. This is the expected behavior when the two devices differ. The email still shows a "Sign in to Claude Console" button, but clicking it on a device other than the one that requested the email generates a verification code. To authenticate, Lucia should go back to the original device, her desktop where she clicked "Continue with email," and enter the code there.